When one Ruby method prepares a Claude API request and other code sends it, the parameters can travel between them as a single object. The sender splats that object with `**` so that its fields become the arguments of `anthropic.messages.create`. In the Anthropic Ruby SDK, the full Params class for this call is `Anthropic::MessageCreateParams`.

```ruby
def build_params(text)
  Anthropic::MessageCreateParams.new(
    max_tokens: 1024,
    messages: [Anthropic::MessageParam.new(role: "user", content: text)],
    model: Anthropic::Model::CLAUDE_OPUS_5_6
  )
end

anthropic = Anthropic::Client.new
params = build_params("Hello, Claude")
anthropic.messages.create(**params)
```